Fallback credit and server-side fallback overlap in their Claude API betas. The `fallbacks` field works with exactly two, `server-side-fallback-2026-07-01` and `server-side-fallback-2026-06-01`, and it returns a 400 error with any other `server-side-fallback` beta. Both of these are also fallback credit betas, so a refusal has the token fields and can return a token. The overlap has a limit: a fallback credit token isn't accepted in the same request as `fallbacks`.